**Connecting the Claude apps gateway to a certificate-issuing identity provider**

Some identity providers hand out certificate credentials in place of client secrets. For an organization whose provider works that way, the Claude Code release of September 28, 2026, version 2.1.284, gave the Claude apps gateway a way to authenticate to the provider as a client using a certificate. That certificate client authentication method is `private_key_jwt`.